One line in the engineering wiki of a furniture-configurator startup says that everything Anthropic retains from its Claude traffic is always encrypted with the startup's own key. A new developer is asked to check whether "always" is accurate.

It has one exception. The startup uses a customer-managed encryption key (CMEK). In rare cases Anthropic preserves specific content beyond the standard retention window, and that content is re-encrypted outside the customer-managed key so that the investigation can continue independent of the key. All other retained content remains under the startup's key.

Access Transparency makes the move visible: an event of type `cmek_preserve` is written to the Compliance API Activity Feed as the record that it happened. The developer corrects the wiki line and notes that filtering the feed with `activity_types[]=cmek_preserve` lists these events, with `resource_details.id` identifying the content.